**Cross-server data flow in MCP programmatic tool calling**

Cross-server data flow is a security consideration in Model Context Protocol (MCP) programmatic tool calling (code mode), where a sandboxed script can pass one tool's result into another tool. Tool results from one MCP server are untrusted input to another server. For that reason the broker, the host that relays the script's calls, should hold brokered calls to the same input-review policy as direct calls. Output truncation by itself does not prevent exfiltration.